**Q: I read that the SEO Toolkit & AI Visibility - Automations.app plugin has no network client. So whatever I give it stays on my machine, right?**

That conclusion goes further than the plugin's Claude marketplace listing does. The listing describes SEO Toolkit & AI Visibility - Automations.app as instruction-only, with no built-in network client or telemetry, so the first part of your belief matches it. It then adds two cautions. First, your AI host may process your inputs remotely. Second, optional authorized tools may send queries, URLs or report parameters to selected providers. The "no network client" statement therefore describes what is built into the plugin itself, and data can still travel by those two routes.